**Isn't ZDR an account-wide thing? We're splitting staging and production into separate Anthropic organizations and I figured both would inherit it.**

They won't inherit it. On the Claude API, Claude Platform on AWS, and Claude Models on Google Cloud (Anthropic managed), zero data retention (ZDR) is switched on organization by organization. Having it on one organization does not automatically extend it to others that share the same account.

Enabling it is a job for your Anthropic account team, and it has to be done for every new organization. For your split, ask them to enable ZDR on whichever organization you are creating if you want it to apply there.